Memory MCP, in the reference file of the claude-automation-recommender skill (claude-code-setup plugin, anthropics/claude-plugins-official), is the Model Context Protocol (MCP) server listed as best for persistent memory across sessions. The skill recommends it for long-running projects that need context remembered, for storing user preferences as settings, and for learning patterns to build knowledge. Its stated value reads: "Claude remembers project context, decisions, and patterns across conversations."